**Do subagents bypass auto mode's checks in Claude Code?**

*A colleague told me that in auto mode a subagent can ask for something the main agent would be blocked from doing, and nothing reviews it. Still true?*

That describes a gap that Claude Code closed in version 2.1.178 (June 15, 2026). Auto mode uses a classifier to evaluate actions, and before that release a subagent could request a blocked action without review. The 2.1.178 update made the classifier evaluate each subagent spawn before the subagent launches. Your colleague's warning applies to older builds, so check your installed version with `claude --version` and make sure it is 2.1.178 or later.